**Q: I'm choosing a UI framework for a Zoom Video SDK client on Windows. My understanding is that native Win32 performs best and the .NET routes need a wrapper. Correct?**

That matches what the Zoom plugin's video-sdk/windows skill (partner-built, in `anthropics/knowledge-work-plugins`) describes. The SDK is a C++ library, and the skill lists three options:

- **Win32 native** uses the SDK directly with the Canvas API and is labeled "best performance".
- **WinForms (.NET)** uses a C++/CLI wrapper plus the Raw Data Pipe.
- **WPF (.NET)** uses a C++/CLI wrapper plus BitmapSource conversion.

The C++/CLI wrapper is the layer that connects the native library to .NET code. All three options are linked to sections of `examples/dotnet-winforms/README.md`.